**Per-task keys and `workspace` blocks in `differentiation.json`**

In `differentiation.json`, the content file of the `k12-lesson-differentiation` skill (anthropics/k12-teacher-skills), every task is registered under its own key in the `shared` registry and pulled into a tier worksheet one at a time, which lets a scaffold sit with its task. This block renders Task 1 as a numbered item:

```json
{"type": "from_shared", "key": "t1", "label": "1"}
```

A `workspace` block, meaning room to write, follows each task and every other prompt students answer: the exit ticket, Reflect, If you finish early, and a tier-only extension.